**Finding history edits in production with a record-only pass**

A team can learn where its app edits conversation history without altering the model's input. It sends the preserved-thinking beta header, omits the field that takes `drop_block` or `error`, and logs the results, ideally before replaying test traffic. This works only where the check on thinking blocks is not enforced by default, which excludes the 5.6 models, Claude Fable 5.2, Claude Mythos 5.2, and Claude Mythos 5.1 on the Claude API, Vertex and Foundry. The count is a floor, since `drop_block` could remove more. The logged items are `thinking_mismatch_allowed` entries.